**Could someone lay out everything that hangs off `client.beta.sessions`? I'm writing a wrapper class for Claude Managed Agents sessions and want full coverage.**

In Python and TypeScript, the session resource itself has six methods: `create`, `retrieve`, `update`, `list`, `delete` and `archive`. Three resources are nested beneath it:

- `client.beta.sessions.events`: `list`, `send`, `stream`
- `client.beta.sessions.threads`: `list`, `retrieve`, `archive`
- `client.beta.sessions.resources`: `add`, `retrieve`, `update`, `list`, `delete`

Threads go one level deeper, with `sessions.threads.events` offering `list` and `stream`. Don't generate the nested wrappers from one template, because the method sets differ. Session resources use `add` where you might expect `create`, and threads have `archive` but no `delete`. All of these calls are beta, and the SDK attaches the `managed-agents-2026-04-01` header for you.